**Q: Which API handles adding a KMS key and tying it to a Claude workspace? I want it in a script.**

Use the Admin API. On Claude Platform, it is the scriptable alternative to the Claude Console for the Claude-side part of setting up customer-managed encryption keys (CMEK): adding your AWS KMS key and attaching it to a workspace. You still create the key and its key policy in AWS beforehand, for example with `aws kms create-key`, and take the ARN from `KeyMetadata.Arn` in the output.

Review the script's workspace and key before running it. The attachment can't be undone, the key can't be removed from the workspace or replaced, and deleting the key leaves Anthropic unable to recover the data it protects.